Suppose an MCP tunnel on Claude Platform (research preview) is already provisioned and its server certificate is close to expiry. Generating and registering a CA or fetching the tunnel token is unnecessary here, since those steps belong to the full provisioning done by `setup init`. What the situation calls for is one new certificate signed by the CA that is already stored, with no API call involved. The command for that is `setup renew-cert`.

```bash
setup renew-cert --output dir:/path
```